**How do I try out one of the helper scripts in claude-tag-plugins against the actual service?**

Export the environment variables the script needs, then run the script directly from your clone of anthropics/claude-tag-plugins. The repository's CONTRIBUTING.md demonstrates this with the search script from the enterprise-search plugin:

```sh
export GLEAN_BASE_URL="https://your-company-be.glean.com"
export GLEAN_API_TOKEN="your-token"
enterprise-search/skills/enterprise-search/scripts/es_search.sh "test query"
```

The values of `GLEAN_BASE_URL` and `GLEAN_API_TOKEN` shown here are placeholders, so substitute your own base URL and token. For a script in a different plugin, the method is the same, with whichever environment variables are relevant to that service.